**Why a fast-changing value skips numbers in a mod's pane**

When a Claude Code mod updates a value very quickly and requests a redraw after every update, the pane displays only the newest value and skips the intermediate ones. Animations hit the same ceiling and can't exceed the redraw limit. The cause is throttling: Claude Code merges requests that outpace the limit into one run of the mod's `ui.render` hook, which sees the data at that instant. This is also why a mod is free to call `$.ui.invalidate` on every data change.